Suppose a plugin depends on a script stored elsewhere in its repository, outside the directory that has `.claude-plugin/plugin.json`. Anyone installing that plugin from the Claude plugin directory would not get the script, since an install delivers one folder and nothing beyond it. Whatever the plugin runs therefore belongs in that folder, known as the plugin folder. The rest of the repository still matters at submission, because a few of the developer portal's checks look at it, although the majority examine only the plugin folder.